Batch savings on the Claude API are capped by a short formula: 50% of the spend on standard-tier traffic that no one is waiting on. Two groups of requests are left out of the base. Requests already running as batch have no further discount to gain, and requests with someone waiting for the response are not candidates, because batch processing adds latency. The discount is worth confirming on Anthropic's Pricing page before the ceiling is computed, and the lever is dropped if the target platform does not support it.